**How to turn a Zoom Video SDK YUV420 frame into a Bitmap**

In a WinForms app built on the Zoom Video SDK for Windows, the C++/CLI wrapper method `ConvertYUVToBitmap` turns a raw YUV420 frame, held in separate Y, U and V buffers, into a `Bitmap`. These steps follow the Zoom plugin's UI Integration Guide in the anthropics/knowledge-work-plugins repository.

1. Create the bitmap with `gcnew Bitmap(width, height, PixelFormat::Format24bppRgb)`.
2. Call `LockBits` with `ImageLockMode::WriteOnly`, then take the `Scan0` pointer of the returned `BitmapData^` as the write target. According to the guide, this direct memory access is 100x faster than `SetPixel`.
3. Loop over every `y` and `x`. Read Y at full resolution, and read U and V at half resolution both horizontally and vertically.
4. Compute red, green and blue with the ITU-R BT.601 integer formulas.
5. Store the bytes in BGR order, the bitmap's format: blue first, green second, red third.
6. Call `UnlockBits` and return the bitmap.

Steps 3 to 5 form the loop body, where `rgbPtr` is the `Scan0` pointer:

```cpp
int Y = yBuffer[y * yStride + x];
int U = uBuffer[(y/2) * uStride + (x/2)];
int V = vBuffer[(y/2) * vStride + (x/2)];

int R = (298 * (Y-16) + 409 * (V-128) + 128) >> 8;
int G = (298 * (Y-16) - 100 * (U-128) - 208 * (V-128) + 128) >> 8;
int B = (298 * (Y-16) + 516 * (U-128) + 128) >> 8;

// Write BGR (bitmap format)
rgbPtr[y * stride + x * 3 + 0] = (byte)B;
rgbPtr[y * stride + x * 3 + 1] = (byte)G;
rgbPtr[y * stride + x * 3 + 2] = (byte)R;
```